# A conversation about wiring Claude's Security posture into a SIEM

Priya runs detection engineering. Tomas administers the company's Claude Enterprise organizations, whose parent organization has the Compliance API enabled.

**Priya:** I want an alert whenever somebody accepts a risk on the Security posture page in claude.ai. Do I poll for results?

**Tomas:** Use the Activity Feed for that. The Compliance API gives you two views. The feed carries the changes that the page records, which is what a security information and event management system ingests, and it shows who accepted which risk, when, and until when. The endpoint gives current results. It suits dashboards, seeing which risks are in effect and verifying the events you stored.

**Priya:** We have several organizations. Does each need its own rule?

**Tomas:** Not for naming reasons. Every control has a display name and an identifier, and the identifier doesn't vary between organizations. Single sign-on is `sso_enabled` in all of them.

**Priya:** Is every control machine-checked?

**Tomas:** Only the automatic kind. `sso_enabled` is one, and its check decides the result unless an attestation is in effect. That's a person's recorded statement about the control. A manual control is decided by a person. An information-only control, like `allowed_invite_domains`, is decided by nothing, so it's reported with no rating.

**Priya:** Why leave anything to a person?

**Tomas:** Anthropic can't read some settings, for example one that lives in a different vendor's console. `oauth_conditional_access` is a manual control, so somebody here has to state where we stand on it.